The build file of a library catalog system written in Java lists a single Anthropic dependency, and its maintainer now wants to call Claude through the library's AWS account. Volunteers also keep small PHP, Ruby and Rust tools that need the same access.

For Claude in Amazon Bedrock, Java takes two artifacts at version 3.27.0, declared through Gradle or Maven. The Gradle form is:

```kotlin
implementation("com.anthropic:anthropic-java:3.27.0")
implementation("com.anthropic:anthropic-java-bedrock:3.27.0")
```

The other three languages are set up from the command line:

```bash
# PHP
composer require anthropic-ai/sdk aws/aws-sdk-php
# Ruby
bundle add anthropic
bundle add aws-sdk-core
# Rust
cargo add anthropic --features bedrock
cargo add tokio --features macros,rt-multi-thread
```

PHP and Ruby pair the Anthropic SDK with an AWS package, while Rust enables the `bedrock` feature on the `anthropic` crate.